**Why the 21st image can reject a request that worked before**

Screenshots of one size pass through a browsing session for many turns, and then a request suddenly returns `invalid_request_error`. A possible cause is the image count: captures from `screenshot` and `zoom` in previous results add up, and beyond 20 images in a request each one must meet a tighter limit. Below that threshold the model's regular size limits still hold. The Claude API performs no downscaling for the browser use tool, so shrinking has to happen in your application before a capture becomes an `image` block in a member result.